The "Open" button next to Claude's memory, in Settings > Your Claude, displays a person's saved memory in the new memory experience. In the older Settings layout, the same content is at Settings > Memory. This view doesn't include Claude Duet's working notes. Removing those notes is done by deleting the user's Claude Duet data.